**Slipping a reminder in beside the results**

*For ages I've added "keep the answer short" after my tool results, and the Claude API took it happily. I assume that carries over now that Claude calls the same tools from code?*

It doesn't carry over. Your habit remains valid for regular client-side tool calls, where text content may follow the tool results. Programmatic tool calling, where code running in the code execution container makes the call, has a stricter rule. While programmatic calls are pending, your response message must contain `tool_result` blocks and nothing else, so even text placed after the results is invalid. Check the `caller` field on the `tool_use` block: a type such as `code_execution_20260120` marks a programmatic call.